# Decision Guide: Choosing a Trigger for the Claude for Manufacturing Morning Report

The Claude for Manufacturing plugin ships no scheduler. Any mechanism that starts a Claude session on a cadence works, and the plugin does not care which one a plant picks. Its scheduling document names three options.

**First, confirm that the job is the morning production report.** Only Chain 3, which produces that report, may run unattended. It is the single chain without an approval gate, and it writes to no system of record: it reads and produces a page. If the job belongs to any other chain, stop, because no other chain in the build should ever be scheduled.

**If the plant runs Claude Code and its scheduling is available,** Claude Code's own scheduling can start the session.

**If the plant prefers an operating-system scheduler,** cron, systemd timers or Task Scheduler can invoke Claude headlessly against a prompt such as "run the morning production report for yesterday".

**If a person asks instead,** that is a legitimate answer, and the document expects most plants to start there. Saying "morning report" at 6:15am produces the same artifact. By the document's account, this costs the supervisor two minutes, compared with the ninety typically spent assembling the report by hand.

**The choice should not change the report.** The plugin's job is to make all three triggers produce the same output. Two properties of the run buy that sameness: idempotence, meaning that a repeat run for a production day rewrites that day's report, and the no-questions rule, meaning that the run never waits for someone to answer.